An internal help desk bot answers employees' laptop questions through Claude on Microsoft Foundry. The company already has dashboards for its web services, but the call to Claude shows up as an unexplained gap. The developer wraps each call in a stopwatch function and prints the result.

OpenTelemetry tracing replaces the stopwatch. On Microsoft Foundry it is available for the Messages API on all models. OpenTelemetry is a vendor-neutral standard in which a span is one step of a request, such as a model request or a tool use. The API and the SDK use attributes from the GenAI semantic conventions, so observability platforms that support those conventions can recognize the spans without extra setup.

One limit matters if the bot later becomes an agent: Managed Agents is not listed as supported for tracing on Microsoft Foundry.